mgdb, the metagenomic database plugin that gives Claude read-only access to proteins from genomes and metagenomes in public sequence archives, can be used in Claude Code. There is one prerequisite for doing so: the user has to add mgdb on claude.ai first. Only after that step is it available for use from Claude Code.